"It connected fine, so why is everything refused?" asks an appliance manufacturer using a warranty-claim triage tool. The tool's credential is correct and works for other customers, yet every call charged to this manufacturer gets 403 `user_profile_not_billable`.

The tool relies on linked billing in Claude Platform OAuth (beta), which bills Claude API usage to the customer's organization. Eligibility requires that the organization pay Anthropic directly. Linking doesn't confirm this: some organizations billed through a cloud marketplace can complete the link, and every request billed to them is then refused with this code.

Nothing on the developer's side shows the organization's status. The way to find out is to ask the manufacturer how its organization pays for Claude API usage. If the answer is a cloud marketplace, the organization isn't eligible, and linking the same organization again won't change the result.